**Zebra BI plugin for Claude: which host does its connector talk to?**

It connects to `mcp.zebrabi.com`. That is the address shown for the Zebra BI MCP connector, which comes included in the Zebra BI plugin listed in the Claude marketplace. The plugin pairs this connector with skills that use it to create IBCS-style charts, tables and data stories from business data, so the connection to `mcp.zebrabi.com` arrives in the same package as those skills.